Server-managed settings and the HKCU registry can't turn on nested model access for a self-hosted Claude Code runner host with a forced login, because the key is ignored in both. The right location depends on how the machine gets its managed settings: the helper's output if a `policyHelper` supplies them, the MDM policy if one exists, or else a managed settings file. The key is `allowNestedModelAccessUnderForceLogin`, available from v2.1.327. It is meant for runner hosts alone, as `forceLoginOrgUUID` and `forceLoginMethod` no longer form a security boundary once it is `true`.